The rebalance, tax-loss harvesting and Roth conversion items in the Claude for Financial Advisors pre-meeting template each report data and carry a short label. Rebalance gives drift against the reference named in the document's Data Note, per the portfolio platform, and is marked "for discussion". Tax-loss harvesting lists positions with unrealized losses that the portfolio platform or custodian returned, also "for discussion". Roth conversion states what the data shows, such as an income change noted in the CRM, and is marked "worth modelling".